A graduate student runs a well-based fluorescence assay in the morning and a gene expression amplification run in the afternoon, and needs the right standard layout for each result.

Both have schemas in the Allotrope Simple Model (ASM), a JSON-based standard for instrument data, as listed in the schema overview of the instrument-data-to-allotrope skill in Anthropic's bio-research plugin. The plate reader schema is `plate-reader/REC/2024/06/plate-reader.schema.json`. Its key fields are `absorbance`, `fluorescence`, `luminescence`, `well-location` (A1-H12) and `plate-identifier`. The qPCR schema sits under the name pcr, at `pcr/REC/2024/06/pcr.schema.json`, and its key fields are `cycle-threshold-result`, `amplification-efficiency`, `melt-curve-datum` and `target-DNA-description`. The morning's readings go into `fluorescence` with a `well-location`, and the afternoon's go into the qPCR fields.